`ICustomizedShareRenderEvent` is the Custom UI event interface for the share render in Zoom Windows Meeting SDK v6.7.2.26830, and the partner-built Zoom plugin's guide says it requires 3 methods. `onSharingContentStartReceiving` reports that the app started receiving shared content. `onSharingSourceNotification` reports that the share source changed or that sharing closed. `onWindowMsgNotification` carries window messages from the share render's child HWND.

```cpp
class ShareRenderEventListener : public ICustomizedShareRenderEvent {
public:
    void onSharingContentStartReceiving() override;
    void onSharingSourceNotification(unsigned int nShareSourceID) override;
    void onWindowMsgNotification(UINT uMsg, WPARAM wParam, LPARAM lParam) override;
};
```